**Sending Claude Code's PR links to an internal review tool**

Teams that review pull requests in an internal tool can have Claude Code's footer badge and tool-result summaries link there instead of to `github.com`. You write a URL template using any of `{host}`, `{owner}`, `{repo}`, `{number}`, and `{url}`, and Claude Code substitutes the values taken from the PR URL. The template goes in the `prUrlTemplate` key, which has no default value and is accepted in user, project, local, and managed settings. Only links that Claude Code renders itself are affected, and GitLab merge request links stay on GitLab.

```json
{ "prUrlTemplate": "https://reviews.example.com/{owner}/{repo}/pull/{number}" }
```